**What recruiting decisions is Manatal's Claude plugin supposed to speed up?**

Manatal's listing in the Claude marketplace names three examples: shortlisting candidates, preparing for meetings and reviewing the pipeline. The claim, in the listing's words, is that "With your recruiting data within reach, you can move faster on decisions that matter, from candidates shortlisting to meeting preparation to pipeline reviews." That is the listing's own description of the benefit. The reasoning it gives is access: the plugin brings Manatal into Claude, where you can search candidates, review jobs and match people to open roles in plain language.